**How `reranker_fn` gets and parses Claude's answer**

`reranker_fn`, the Python re-ranker in the Claude Academy course "Claude with Amazon Bedrock", ends with two lines. The first calls a `chat` helper with `messages` and with three backticks as the stop sequence. The second parses the response text as JSON and returns the value under `document_ids`, which holds the IDs in the order Claude ranked them.

````python
result = chat(messages, stop_sequences=["```"])
return json.loads(result["text"])["document_ids"]
````